The organization ID reaches Anthropic alongside each feature variant that Claude for M365 displayed when the user is signed in with a Claude account, because the Office add-in then reports those variants directly. That direct report is additional to one that occurs in all deployments, including third-party platform deployments on an organization's own endpoint. The report common to all of them is a usage event, sent once for each feature variant shown.